**Keeping clusters apart when their issuer URLs are identical**

Several self-managed Kubernetes clusters can report the same issuer URL; kubeadm clusters typically use `https://kubernetes.default.svc.cluster.local`. The URL alone then cannot tell their tokens apart in Workload Identity Federation for the Claude API. To scope access by cluster, take the key set (JWKS) that `kubectl get --raw /openid/v1/jwks` returns in each one and register it separately in `inline` mode. A cluster's federation rules then reference only the matching `fdis_...` ID, which leaves every cluster with a federation issuer of its own.